**Q: New to this. I got `"allowed_warning"` back from the Python Agent SDK. Does that mean I've already been blocked?**

No. `"allowed_warning"` means you are approaching the rate limit, while `"rejected"` is the value that means the limit was hit. In the Python Agent SDK (`claude-agent-sdk`), the value comes from `RateLimitInfo.status`, where `RateLimitInfo` is the rate limit state carried by a `RateLimitEvent` message. The field's type is `RateLimitStatus`, which has exactly three possible values:

```python
RateLimitStatus = Literal["allowed", "allowed_warning", "rejected"]
```

A change from `"allowed"` to `"allowed_warning"` is the moment to warn your users. When the status is `"rejected"`, your application should back off.